The engineering work is finished, and Oliver, a product manager at a scheduling startup, must now decide how customers will get the new Claude integration into their accounts.

The integration is an MCP server, and people add such a server to Claude as a connector in one of three ways:

1. **As a custom connector**: a user or an organization Owner enters the server's URL, and Anthropic does not review it.
2. **From the directory**: the startup publishes the server there after Anthropic approves it, so people find it in Claude.
3. **Inside a plugin**: the server is bundled with the skills that teach Claude to use it, and people install both together.

Oliver can match the route to his goal. A URL suits customers he contacts directly, a directory listing makes the connector discoverable, and a plugin delivers the skills along with it.